**Q: When a user leaves my Zoom Video SDK session in Unity, I think I also need to remove my event listeners. Is that so, and what else belongs in cleanup?**

That's correct. The Video SDK Unity 5-Minute Preflight Runbook in the partner-built Zoom plugin (in Anthropic's knowledge-work-plugins repository) says to remove listeners to avoid duplicate callbacks on rejoin. Cleanup also includes leaving or ending the session and releasing helper and client resources. The same part of the runbook, which covers cleanup and upgrade posture together, adds one item for upgrades: re-check SDK version compatibility before deployment updates.